**Loading the Zoom Cobrowse SDK in the Form Completion Assistant quick start**

`ZoomCobrowseSDK` is the global that the customer's page defines in the quick start pattern of the Zoom plugin's Form Completion Assistant guide (Anthropic's knowledge-work-plugins repository). A loader snippet creates the global and inserts a non-async script whose URL contains `ZOOM_SDK_KEY`, the app's SDK key, and ends in `2.13.2`.

```javascript
const ZOOM_SDK_KEY = 'YOUR_SDK_KEY';

(function(r, a, b, f, c, d) {
  r[f] = r[f] || { init: function() { r.ZoomCobrowseSDKInitArgs = arguments }};
  var fragment = a.createDocumentFragment();
  function loadJs(url) {
    c = a.createElement(b);
    d = a.getElementsByTagName(b)[0];
    c["async"] = false;
    c.src = url;
    fragment.appendChild(c);
  }
  loadJs(`https://us01-zcb.zoom.us/static/resource/sdk/${ZOOM_SDK_KEY}/js/2.13.2`);
  d.parentNode.insertBefore(fragment, d);
})(window, document, "script", "ZoomCobrowseSDK");
```